**A setting nobody wrote down**

Searching the codebase of a real-estate listing writer for any mention of how hard the model should work turns up nothing. The team tuned its prompts on Claude Sonnet 5.5 and never touched that control, so the app has always run on whatever the model chose by default.

The control is effort, a setting with levels such as `medium` and `high`. On Claude Sonnet 5.5 its default is `high`. Claude Sonnet 5.6 (`claude-sonnet-5-6`), released on December 21, 2026, came with a default of `medium`. Changing only the model ID would therefore move this app from `high` to `medium` without any visible edit.

For apps that relied on the `high` default, the guidance was to test several levels and set one explicitly. The team can run sample listings at each candidate level, compare the drafts, and put the chosen level in the request.